Downloading a Zoom recording once it is complete calls for two steps in order: first receive the webhook event, then fetch the details through Zoom's REST API. Here the event leads and the API call follows. The webhooks subscriptions reference of the Zoom plugin for Claude, a partner-built plugin in Anthropic's `knowledge-work-plugins` repository, counts this among its skill chains, its term for workflows joining webhooks with API calls, and labels it Webhooks → REST API.